The "Download itinerary" link on a cycling-tour operator's site leads nowhere. The developer had wired it straight to Claude's reply, expecting the PDF itself to be in there.

When an Agent Skill such as `pdf` makes a document, the file is created and saved in the code execution container. What the Claude Messages API response includes is a file reference with a file ID. Two steps remain before the document is in hand.

First, extract the ID from the response: generated files appear as `bash_code_execution_output` items inside a `bash_code_execution_tool_result` block, and each item has a `file_id`. Second, fetch the file through the Files API. In the Python SDK:

```python
file_content = client.files.download(file_id=file_id)
file_content.write_to_file("itinerary.pdf")
```

The site's link can then serve the saved copy.